A dashboard for a coding-interview practice tool logs one number per Claude request: seconds until the reply is complete. Long explanations look terrible on it, even when text began to appear almost at once, and the team cannot tell which requests left candidates staring at a blank panel.

The missing metric is time to first token (TTFT). A token is the smallest individual unit of a language model, such as a word, subword, or character. TTFT measures the interval from the model receiving a prompt to the model generating the first token of its output. The lower the TTFT, the sooner the model can begin responding.

The existing number corresponds to latency, the delay between submitting a prompt and receiving the generated output. Adding TTFT as a second column shows how quickly each reply starts.